**Decision Guide: Writing Dose-Change Rules in Section 6.1.2**

Section 6.1.2, Dosing and Administration, of the FDA Clinical Protocol Template in the clinical-trial-protocol skill (anthropics/healthcare on GitHub) sets out what a protocol says about changing a dose. The questions below sort those instructions.

**What is stated as mandatory?** The template's wording is: "The protocol must state explicitly the dose-limiting effects that are anticipated."

**Does the trial escalate doses?** If applicable, describe the escalation scheme and dose regimen in exact doses, not percentages. State any minimum period that must pass before a participant's dose might be raised to the next higher dose or dose range, and give the criteria for deciding on escalations.

**What happens when a participant responds well?** The protocol should specify whether administration would progress to still higher doses.

**What triggers a dose change?** If applicable, state the conditions, paying particular attention to failure to respond and to toxic or untoward changes in stipulated indicators. The template's example is white blood cell count in cancer chemotherapy.

**Are laboratory abnormalities or adverse events known?** Address dose modifications for specific abnormal laboratory values of concern or for other adverse events (AEs) known to be associated with the planned intervention. If appropriate, provide a dose de-escalation schema with intervention modifications.

**Should withdrawal reasons be listed here?** They should not be restated. Cross-reference the relevant sections instead.

**Is the intervention a device?** Much of this guidance is specific to drugs, but similar considerations apply to certain devices. Some have adjustable settings, including settings for energy delivery to participants, and others must be sized correctly for each participant. Describe these considerations as applicable.